**Q: We suspect the same kinds of outage keep coming back. A colleague said the Rootly plugin for Claude has something that looks at patterns across incidents. Is she right?**

She is. The Rootly plugin includes `retro-analyst`, which its marketplace listing describes as a reliability pattern analyst. It is intended for retrospectives, for recurring-incident clustering and for systemic improvement recommendations. Recurring-incident clustering, the grouping of incidents that keep repeating, is the part that matches your suspicion about returning outages. The recommendations are systemic, so they address improvements at the level of the system as a whole.